The usage event filter in Claude for M365, Anthropic's add-ins for Office apps, runs before an event is sent to Anthropic's server at `pivot.claude.ai`. It removes the fields known to carry file names, file paths, error text, and the names of connectors and their tools. The filter matches field names, so such text stays in the event if it sits in a field the filter does not name. Events that load an Excel workbook or a PowerPoint presentation carry an unsalted hash of the file's path or address.